The code-review plugin's `/code-review` command, kept in anthropics/claude-plugins-official, requires the full git sha in every code link that Claude places in an inline pull request comment. The git sha is the commit hash that follows `blob/` in a GitHub URL, and Claude must provide it in full. The command warns that a link built with a shell command will not work:

```
https://github.com/owner/repo/blob/$(git rev-parse HEAD)/foo/bar
```

Its explanation is that the comment is rendered directly in Markdown.